Every night, Oskar's Python script asks an agent for JSON describing a company. His loop skips messages flagged as errors, yet on some nights the script still crashes with an uncaught exception.

He is using structured outputs in the Claude Agent SDK, which validates the agent's answer against a schema and re-prompts on mismatch. If validation fails within the retry limit, the result is an error such as `error_max_structured_output_retries`. A single-shot `query()` yields that error result and afterwards raises in Python, or throws in TypeScript. Checking `is_error` alone therefore misses the exception. The whole loop belongs inside `try`/`except` (`try`/`catch` in TypeScript).

```python
from claude_agent_sdk import query, ClaudeAgentOptions, ResultMessage

schema = {"type": "object", "properties": {"company_name": {"type": "string"}}}

async def main():
    try:
        async for message in query(
            prompt="Research Anthropic",
            options=ClaudeAgentOptions(
                output_format={"type": "json_schema", "schema": schema}
            ),
        ):
            if isinstance(message, ResultMessage) and not message.is_error and message.structured_output:
                print(message.structured_output)
    except Exception as error:
        print(f"Session ended with an error: {error}")
```